A historian, Odile, has been uploading transcribed letters to a classic Claude project for months. She worries that the collection will soon be too large, and she is considering splitting it into several smaller projects by decade.

On a paid Claude plan she may not have to. When a project's knowledge, meaning the files uploaded to its knowledge base, approaches the context window limit (how much text Claude can take in at once), Claude automatically enables RAG mode. This mode expands the project's capacity.

Odile does not need to switch it on herself. She keeps adding letters with the "+" button in the knowledge base, and Claude enables RAG mode as the limit gets close. The automatic expansion is for paid plans, so she should check that she is on one.